The reorder-policy skill is a SKILL.md file in Anthropic's `anthropics/cwc-workshops` GitHub repository, located at `agent-decomposition/.claude/skills/reorder-policy/SKILL.md`. It belongs to the StockPilot materials from Workshop W5 at Code with Claude 2026, and those materials are not maintained and do not accept contributions. StockPilot is the workshop's example inventory-management agent for an outdoor-gear retailer. The skill holds its reorder rules, which settle whether to reorder a SKU (a stock-keeping unit, one product line in the inventory) and how many units to order.